Look at the MCP server's documentation early if you plan to have a Claude Managed Agents agent authenticate to it as itself. The approach works only where the server accepts Anthropic's signed grants, and teams that run their own server have to add that acceptance. The agent's configuration matters as well: it needs to declare the server it will use. Both conditions must hold for workload authorization grants (WAG), a Claude API beta that your organization gets by request.